**Q: My plain Claude prompt classifier keeps mixing up categories. I have labeled tickets, so do I need to fine-tune?**

You can use those tickets without fine-tuning through retrieval-augmented generation (RAG), which means fetching relevant examples and placing them in the prompt. The Python function `rag_classify` in the Claude Cookbook guide "Classification with Claude", which runs on Claude Haiku 5.5, extends a simple classifier in three steps:

1. It retrieves the 5 most semantically similar training examples from a vector database of embedded tickets.
2. It formats them as few-shot examples in XML, with `<query>` and `<label>` tags showing how each was classified.
3. It injects them into the prompt before asking Claude to classify the new ticket.

Retrieval is one call, where `X` is the ticket text:

```python
rag = vectordb.search(X, 5)
```